**Reference card: minimum cacheable prefix by Claude model**

In Claude prompt caching, the prefix is everything rendered up to a `cache_control` breakpoint. It is stored only when it reaches a length set by the model.

| Minimum | Models |
|---|---|
| 4096 tokens | Opus 4.6, Opus 4.5, Haiku 4.5 |
| 2048 tokens | Opus 4.7, Mythos Preview, Haiku 3.5 |
| 1024 tokens | Opus 4.8, Opus 4.1, Opus 4, Claude Sonnet 5, Sonnet 4.6, Sonnet 4.5, Sonnet 4 |
| 512 tokens | Claude Opus 5, 5.5, 5.6; Claude Fable 5, 5.1, 5.2; Claude Mythos 5, 5.1, 5.2; Claude Sonnet 5.5, 5.6; Claude Haiku 5.5 |

Confirm the bottom row against Anthropic's prompt caching docs before relying on those values.

**Reading the table.** Look up the exact version instead of reasoning from the family name. The Opus line runs 1024 (Opus 4 and 4.1), 4096 (Opus 4.5 and 4.6), 2048 (Opus 4.7), 1024 (Opus 4.8) and 512 (Claude Opus 5), so the threshold rose before it fell. Haiku follows a similar path: 2048 on Haiku 3.5, 4096 on Haiku 4.5, 512 on Claude Haiku 5.5. Claude Sonnet 5 belongs to the 1024 group even though Claude Opus 5 is in the 512 group.

**Sample lookup.** With a prefix of 3K tokens, Claude Opus 5, Opus 4.8 and Sonnet 4.6 all create an entry. Opus 4.6 and Haiku 4.5 decline without any notice.

**Platforms.** The thresholds hold on every platform that offers the model. For Amazon Bedrock, Anthropic's docs additionally refer developers to AWS's prompt caching documentation, which covers per-model minimums, failure behavior and the names of usage fields there.